**Input and output of `Resource.ofGitHubRepository(...)`**

`ofGitHubRepository(...)` is a factory method on `SessionCreateParams.Resource` in the Anthropic Java SDK. Its input is a built `BetaManagedAgentsGitHubRepositoryResourceParams`, which describes a GitHub repository by URL, mount path and token. Its output is a session resource for Claude Managed Agents (beta). The method comes into play when several repositories are gathered in a `java.util.List` through `List.of(...)`, with one call for each element.

```java
SessionCreateParams.Resource.ofGitHubRepository(BetaManagedAgentsGitHubRepositoryResourceParams.builder()
    .url("https://github.com/org/backend")
    .mountPath("/workspace/backend")
    .authorizationToken("ghp_your_github_token")
    .build())
```